**Q: Which port, cert paths and timeout does `mcp-proxy` use in the reference Docker Compose stack for a Claude Enterprise MCP tunnel?**

The stack's proxy gets them from `config/mcp-proxy.yaml`. Apart from the `routes` and `upstream` blocks, the reference file has these settings:

```yaml
listen_addr: ":8080"
log_level: info
shutdown_timeout: 30s
local_tunnel_client: true
tls:
  cert_file: /data/tls.crt
  key_file: /data/tls.key
```

So the proxy listens on `:8080`, logs at `info`, has a `30s` shutdown timeout, and reads its server certificate and key from `/data/tls.crt` and `/data/tls.key`. Watch `local_tunnel_client: true` when you edit the file, because with that setting the proxy refuses any key in it that it doesn't know.